# Glossary: sandbox networking terms in self-hosted Claude Managed Agents on Kubernetes

**Sandbox pod.** The pod in the namespace `cma` where a worker runs an agent's shell and file tools. The dispatcher gives each session its own.

**`egress.mode`.** The setting in `cma-values.yaml` that decides what sandboxes can reach. All three values allow your servers and the dispatcher. It governs only the sandbox's own traffic.

**`closed`.** The default mode. A sandbox gets no DNS server, so commands such as `pip install` or `curl` to a website fail.

**`gateway`.** The mode that adds the hosts you list, reached through the egress gateway.

**`publicInternet`.** The mode that adds a DNS server and the public internet. Code in the sandbox can send out any data that it can read.

**`egress.cmaServer`.** The block that opens the path from sandboxes to your servers:

```yaml
cmaServer:
  pods:
    namespace: cma-server
    matchLabels:
      anthropic.com/role: server
  port: 8400
```

**`egress.clusterCIDRs`.** In a `publicInternet` install, the list of addresses to block. The cluster's API endpoint belongs here, written like `203.0.113.10/32`, because it usually has a public address.

**Private ranges.** The four ranges that the chart blocks without being told: `10.0.0.0/8`, `172.16.0.0/12`, `192.168.0.0/16`, and `100.64.0.0/10`. A pod, service, or node range outside these four has to be added to `egress.clusterCIDRs`.

**Server-side traffic.** Model calls and connections to MCP servers. Your server makes these, not the sandbox, so they work under any mode, `closed` included. An agent can still send data through them.